**`mode: "mask"` for sandbox credential files**

`mode: "mask"` was added for Claude Code sandbox credential files on Linux and WSL in version 2.1.221, released August 4, 2026.

```
mode: "mask"
```

With it, sandboxed commands read a sentinel copy in place of the real content. The sentinel covers the whole file, or just the spans captured by an `extract` regex. The sandbox proxy substitutes the real value on egress. On macOS, file masking falls back to `deny`.